**View details** is the control on Claude Desktop's "Ask your IT team to fix the configured SSH program" card that starts the diagnosis of a failed SSH remote session on Windows. For a per-user OpenSSH client, meaning a client under the user's `AppData\Local` folder that `sshClientPath` names (Claude Desktop 4.4212.0 or later), select it and read the `Claude needs:` line first. The card doesn't always have that line. When it is absent, read the `ssh:` line instead.